An integration engineer connects her agent to a dozen MCP servers and asks each one what it can be watched for by sending `events/list`. Several reply with error `-32601`, and she has started treating that error as her feature test.

The error is the expected answer, but the probing breaks a rule. In the MCP Events extension (SEP-3415, created 2026-10-05, for protocol revision `2026-07-28` and later), every `events/*` request is initiated by the client, and a client MUST NOT send one to a server that has not advertised the extension. A server that doesn't offer Events answers any such request with `-32601` (Method not found).

Her client should first read the capabilities returned from `server/discover`, look for `io.modelcontextprotocol/events` under `extensions`, and send `events/*` requests only to servers where that key is present.